Who holds the token while a Claude turn waits to be continued? The client does: the Messages API returns a resumption token at the pause, and the application sends it back with the complete blocks to continue. Because the token stays with the client, the pause brings no extra retention under zero data retention (ZDR). This describes Resumable Messages, in beta on select models. It doesn't remove the data retention requirements that a particular model has.